Setting `DOC_TEST_MODE` shrinks Anthropic's Python example of an orchestration mode (default fan-out to parallel subagents on the Claude API) to a minimal run. The main and subagent loops drop to one turn each, and a Workflow call is capped at 2 subtasks. The environment variable exists so that an automated docs harness can check that the file compiles and completes quickly. Leave it unset when running the example yourself.

```python
DOC_TEST_MODE = bool(os.environ.get("DOC_TEST_MODE"))
MAX_TOTAL_SUBTASKS = 2 if DOC_TEST_MODE else 200
MAX_SUBAGENT_TURNS = 1 if DOC_TEST_MODE else 15
MAX_MAIN_TURNS = 1 if DOC_TEST_MODE else 30
```